**Q: I've been using Claude Cowork for a bit, and I keep typing out the same background about my work whenever I hand it something. Is there a feature I should read up on, and does any course cover it?**

Look at global instructions and projects. The Claude Academy course "Introduction to Claude Cowork" presents these two features as ways to give Claude Cowork standing context, meaning background that stays in place. The lesson is titled "Standing context: Global instructions and projects". You'll find it in the group "Make Claude Cowork yours", where it follows "Get better results faster" and comes before the lessons on skills and plugins. The course is at academy.claude.com.